A consultant, Felix, ships the same Go application to three clients. One uses Google's Vertex in Europe, one uses Amazon Bedrock, and one buys Claude through AWS. He wants a single SDK version that serves them all.

Three releases of the Anthropic Go SDK (anthropic-sdk-go) are relevant. Version 1.35.0 (2026-04-10) added the Vertex EU region. Version 1.36.0 (2026-04-14) made the Bedrock Mantle client use the auth header; that client, `AnthropicBedrockMantle`, had been added in 1.32.0 (2026-04-07). Version 1.42.0 (2026-05-11) added an AWS client for Claude Platform on AWS.

The AWS client and the Bedrock Mantle client are separate additions, so Felix picks the one that matches each customer's setup. Pinning 1.42.0 or later gives him all three changes.